**Migration checklist time: our refusal retry leaves Microsoft Foundry for Amazon Bedrock next sprint. It redeems credit using `server-side-fallback-2026-07-01`. Anything to change?**

Change the header. No `server-side-fallback-*` beta header is listed for fallback credit on Amazon Bedrock, so you can't count on the one that you send today. Bedrock's listed headers are `fallback-credit-2026-07-01` and `fallback-credit-2026-06-01`. The same swap is needed for Amazon Bedrock (bedrock-runtime) or Claude Models on Google Cloud (Google managed).

Fallback credit, which is in beta, makes a retry of a refused Claude request on another model cheaper. After the move, confirm that it applied by reading `usage.fallback_credit` on the retry's response and looking for this value:

```json
"fallback_credit": { "status": { "type": "redeemed" } }
```

On Bedrock the token is bound to your caller identity, as there are no workspaces.